How you installed an MCP tunnel decides where its token comes from. For MCP tunnels on Claude Platform (research preview) deployed with Docker Compose, a manual install uses the value copied from the tunnel detail page in the Claude Console, while an install with programmatic access (Workload Identity Federation) uses the output of `sudo cat data/tunnel-token`. Either value ends up in the same environment variable, `TUNNEL_TOKEN`.

```bash
# Manual flow
export TUNNEL_TOKEN='eyJ...'

# Programmatic-access flow
export TUNNEL_TOKEN=$(sudo cat data/tunnel-token)
```